A restaurant ordering bot on the Claude API has a tool whose schema lists the dishes on offer. The kitchen switches to the dinner menu while a customer is still chatting, and the developer wants the model to see the updated definition without losing its earlier reasoning.

Editing the definition in `tools` fails the preserved-thinking prefix check, which requires the conversation before each replayed `thinking` block to stay unchanged. The break is reported as `tool_schema_changed`. The right approach depends on one beta.

Without the `inline-tools-2026-09-15` beta, no append-only form expresses a change under the same tool name. Offering the changed text under a new tool name is the only way.

With `inline-tools-2026-09-15`, append a `tool_addition` block carrying the new definition instead. That block relies on mid-conversation `role: "system"` messages, which some models, such as Claude Sonnet 5, do not accept.